Video lessons look appealing to a curriculum designer until she considers a student who tops up phone data a little at a time and would run out quickly. Rising Academies chose a text-based format for its Claude-supported tools, Rori for students and Tari for teachers, with that user in mind. According to Product Manager Owen Henkel, people across many regions where the organization works typically buy mobile data in small amounts, "perhaps one gigabyte for a dollar." He notes that text conversations use significantly less data than video, which makes the solution more cost-effective and accessible. Anthropic's case study adds that on pay-as-you-go data plans, video content would be cost-prohibitive, while text stays affordable.